**Q: When Claude Code hands part of a job to a helper, what is actually happening? Is that helper sharing my conversation's context window?**

That handoff is a call to the built-in `Agent` tool. It spawns a subagent to handle a task, and the subagent has its own context window rather than working inside yours. One condition can change the result: when agent teams are enabled in Claude Code, an `Agent` call that carries a `name` can launch a teammate instead of a subagent. The same tool name, `Agent`, covers both cases, and it is the exact string to use if you want to refer to the tool in permission rules, subagent tool lists or hook matchers.